# Decision guide: acting on a region's encryption key status

For Claude on Google Cloud's Agent Platform, the customer-managed encryption key control (`cmek`) sets a key from your Google Cloud KMS for each region. The Claude API's beta endpoint Get Google-Managed Project Data Controls reports its state.

**First, does this control govern the requests in question?** It does if they name no user profile, or if the user profile they name has no key of its own for the project.

**Then choose by the region's status `type`:**

| Status | What it says | Next move |
|---|---|---|
| `not_configured` | The region has no key set | Set one if the region should use your key |
| `pending` | Validation is under way, or it passed and the key is not yet applied | Read `error` for the reason the latest attempt failed, if one did |
| `active` | The key was validated and is applied | Check `error` and the timestamps |
| `failed` | Validation retries ended before the key passed | Read `error`, then send the region a key again |
| `suspended` | Anthropic withdrew or paused approval of customer-managed keys for the project | Treat the control as not applied in that region |

**Is a new key needed after `failed`?** No. Sending a key restarts validation, and the key that just failed may be reused.

**Is `active` with a `null` error proof of health?** It is not. A non-null `error` explains why Google Cloud KMS refused the region's most recent use of the key, but its absence does not establish that the key works. `last_checked_at` gives the time KMS last answered successfully for the key, and `validated_at` gives the time the region most recently became `active`.